**Stopping Manual mode review requests at an LLM gateway**

An administrator who wants Claude tab sessions in **Manual** mode to stop sending review requests through an LLM gateway, in Claude Desktop 19.28495.1 or later, gives up a safeguard. Shell commands in those sessions go back to the behavior of earlier versions, running without the model provider's review and, by default, without an approval prompt. Setting `autoModeEnabled` to `false` doesn't achieve this. The way to do it is to set `inferenceGatewayAutoModeServerChecks` to `false`, which turns off **Server-side Auto mode checks**.